A university teaching assistant, Amara, is building a small app that shows what happened during each drawing session on a class's Zoom whiteboard and downloads the activity file afterwards. She wonders whether the account-wide permission unlocks more calls than the ordinary one.

It unlocks the same five. According to the classic OAuth scopes reference in the partner-built Zoom plugin for Claude, `whiteboard_content:read` and `whiteboard_content:read:admin` are both associated with List whiteboards sessions, List whiteboard sessions activities, Download Whiteboards activity file, Get whiteboard export generation status, and Download whiteboard export.

Scopes are the named permissions a Zoom app requests, and these two differ in their described reach. The first is "View and export whiteboard content", while the admin version is for viewing and exporting the account's whiteboard content. Amara therefore chooses by whose boards her app must read.